**Q: How can I see when my Managed Agent calls one of its built-in tools? I want a log of what it ran.**

Look for `agent.tool_use` events. In the Claude API's Managed Agents beta, a session emits this event whenever the agent invokes a built-in agent tool, and the List Events endpoint can filter for it:

```
GET /v1/sessions/{session_id}/events?types[]=agent.tool_use
```

Each event has an `id`, a `name` (the agent tool being used), an `input` map and a `processed_at` timestamp. Three more fields are optional: `evaluated_permission` (`allow`, `ask` or `deny`), `evaluation` (the permission policy that produced that decision) and `session_thread_id`. This event type covers built-in tools only. Calls to MCP server tools arrive as `agent.mcp_tool_use`, and custom tool calls arrive as `agent.custom_tool_use`.